**The two deployment paths for a corrected MCP tunnel domain or ID**

A Claude Enterprise MCP tunnel has two deployment paths for a corrected domain or ID, and the install's server certificate decides which applies. When you supplied the certificate yourself, the setup component doesn't run; every install made with `kubectl apply` is in this group. When setup issued the certificate, you remove the domain that setup stored and run setup again, and that holds even if the tunnel ID was the only wrong value. Research preview tunnels can use these paths only on release 3.0.0 or later.